**GLG in the Claude Marketplace: An Overview**

GLG is a plugin offered through the Claude marketplace at claude.com/marketplace/plugins/glg. Its entry carries the tagline "Expert intelligence, instantly in your workflow" and an "Add to Claude" link. The listing's central claim concerns reach: it says that GLG gives the user instant access, directly in Claude, to what it calls the world's largest expert network.

Three activities define what that access is for, according to the listing. A user can search thousands of expert transcripts. The same user can explore insights across industries. A user can also review content from research calls of their own. The listing stresses that all three happen without the user leaving their workflow, which is the idea that the tagline states in short form.

The listing also makes a claim about where answers come from. It states that "Every response is grounded in named, verified experts from moderated GLG-hosted conversations". Three conditions are packed into that sentence: the experts are identified by name, they are verified, and the conversations in which they speak are moderated and hosted by GLG. The listing's term for the resulting material is "primary intelligence", and it says that this gives users what they need to make faster, more confident decisions.

The size of the network, the number of transcripts and the grounding of every response are all statements made in GLG's marketplace listing and describe the plugin in the listing's own terms.